**Tool call JSON that departs from the schema when using the OpenAI SDK with Claude**

A function call returned through an official OpenAI SDK pointed at the Claude API may contain JSON that doesn't match the function's schema, even though the request asked for strict function calling. The cause is that Anthropic's OpenAI SDK compatibility layer disregards the function-calling `strict` parameter, leaving conformance unguaranteed. Schema enforcement is available by another route: calling the native Claude API with its structured outputs feature.